**Who reviews Safety Cases**

Someone on your own team needs to be named as reviewer when a Claude Platform workspace moves to Enterprise Frontier Safeguards (EFS, beta). Any Safety Cases that Anthropic sends for review become your organization's responsibility. The reason is a workspace setting that can't be on alongside EFS. Saving the EFS choice in the Claude Console turns that setting off, and it stays off as long as EFS applies. Its name is Anthropic Human Review.